Short questions arriving one by one, with no batch of clickable options, are the fallback form of the interview that builds an eval for a Claude-powered app. This can happen in a headless run of `/claude-api build-eval`, a command of the `claude-api` skill. The cause is that `AskUserQuestion`, the tool ordinarily used to put several related decisions to the user in one call, may not be available there.